So that the memory would have a team's chat decisions, a developer on the sample project tidewick copied them out by hand. That is the account given by one example file for the Claude Managed Agents cookbooks, which cover Anthropic's hosted agent runtime. Six dated entries record maintainer decisions, such as keeping Python 3.11 as the minimum version until at least the end of 2026, and a last entry leaves undecided whether predictions should carry the station's datum in their output. These notes, which state that they are not a transcript despite their folder, are kept in the anthropics/claude-cookbooks GitHub repository at `managed_agents/example_data/memory_distill/transcripts/00-maintainer-notes.md`.